**Typed JSON arrives as tool input in a Claude Agent SDK stream**

Someone watching raw stream events in the Claude Agent SDK will find the agent's structured JSON among the tool input chunks, the `content_block_delta` events whose delta type is `input_json_delta`. This applies when `includePartialMessages` (TypeScript) or `include_partial_messages` (Python) is on. These chunks have not passed validation; `ResultMessage.structured_output` holds the validated result at the end. The tool call they belong to is named `StructuredOutput`. Inside a TypeScript message loop, its start can be detected like this:

```typescript
if (message.type === "stream_event") {
  const event = message.event;
  if (
    event.type === "content_block_start" &&
    event.content_block.type === "tool_use" &&
    event.content_block.name === "StructuredOutput"
  ) {
    console.log("Structured output is starting");
  }
}
```